**Q: Is HIPAA eligibility decided feature by feature within Claude Managed Agents? And which endpoints does the data-handling status refer to?**

It is one status for the whole product. Claude Managed Agents (beta) is not eligible for HIPAA, and that holds for all of its sub-features, including memory stores in self-hosted sandboxes.

Both the HIPAA status and the zero data retention (ZDR) status apply to these endpoints:

- `/v1/agents`
- `/v1/sessions`
- `/v1/environments`

The two statuses differ in one respect. Managed Agents is also not eligible for ZDR, but that rule has an exception for self-hosted Managed Agents under Legacy ZDR. That exception concerns ZDR only.